# FAQ: why is Claude Code on a model I didn't expect?

**My new session started on Opus 5.5.**
Pro, Max, Ultra, Team, and Anthropic API accounts default to Opus 5.6. On the Anthropic API, including subscription plans, having fast mode on can start those sessions on Opus 5.5. Enterprise members get Opus 5.6 when their organization allows it, and Opus 5.5 or another allowed model when it doesn't.

**I chose `opusplan`, yet Sonnet is writing the code.**
That is the design of the alias. It gives plan mode to `opus` for complex reasoning and architecture decisions, and hands execution, meaning code generation and implementation, to `sonnet`.

**Sonnet is now doing the planning too.**
Once an `opusplan` conversation passes 200K tokens, plan mode uses `sonnet`. Running `/compact` brings `opus` back for planning.

**I chose `haiku`, but plan mode runs on Sonnet.**
The `haiku` alias uses Sonnet in plan mode. On the Anthropic API and Claude Platform on AWS, the `availableModels` allowlist may block that Sonnet version. Plan mode then uses the newest Sonnet on the list, as long as the `haiku` alias is itself allowed, and uses Haiku when no version qualifies.

**A notice said Claude Code switched models, and I never saw a fallback configured.**
A fallback chain is a list of backup models set by flag or in settings. Claude Code doesn't announce it at launch, and `/status` leaves it out, so the switch notice in an interactive session is the earliest sign that one exists.